Background, then action, then implementation: a board consent's body moves in that order, and a multi-resolution consent runs through the WHEREAS/RESOLVED block again for every further action.

```
WHEREAS, [background recital — one or two sentences stating the relevant facts
and why the board is being asked to act]; and

WHEREAS, [additional recital if needed]; and

NOW, THEREFORE, BE IT RESOLVED, that [the specific action being approved,
in precise language — name names, state amounts, reference the specific
agreement or instrument where applicable];

RESOLVED FURTHER, that [any related or implementing resolution — e.g., the
specific officers authorized to sign documents, the authority granted];
```

The recitals explain why the board is asked to act, and the resolutions record what it approves. This layout is the standard template in the `/written-consent` skill of Anthropic's claude-for-legal corporate-legal plugin.